Identifying the target of a role permission takes zero, one or two String fields, depending on the resource kind. Two kinds need a pair: `connector_id` with `tool_name` for `connector_tool`, and `connector_id` with `scope` for `connector_scope`. A lone `connector_id` identifies a `connector`, and a UUID in `organization_id` identifies an `organization`. Nothing is listed for `all_connectors`. The Anthropic Terraform provider (public beta) nests these fields under `items.resource` in the `anthropic_beta_rbac_role_permissions` data source.